# Decision guide: is my Claude Code setting actually in effect?

Claude Code handles unusable configuration in several ways. Match the message you see to learn how much was lost and what to do next.

**Did you start the run with `-p`?** Broken settings in a `-p` run show up as `These settings files have errors`, `did not load, so nothing in them is in effect`, or `These settings entries were skipped`. Assume that a file named as not loaded contributes nothing, and that skipped entries are inactive.

**Did you send settings through `applyFlagSettings()`?** This call is all or nothing. One request with invalid settings yields `apply_flag_settings: nothing in this request was applied and earlier settings stay in force`. The previous configuration is still active, so fix or remove the invalid settings and send the request once more.

**Is it a permission rule?** A rule in the `Tool(content)` form that is malformed gets skipped individually: `Invalid permission rule "..." was skipped: Malformed Tool(content) rule`. A name that corresponds to no known tool produces `matches no tool · check for typos`, which calls for a spelling check.

**Is it `permissions.defaultMode`?** The setting may be valid and still unused. Claude Code disregards it whenever the environment variable `CLAUDE_CODE_SUBPROCESS_ENV_SCRUB` is set, so inspect the environment first.

**Is it a sandbox deny path?** A deny path located on another computer is not enforced, as `sandbox deny path on another computer is not enforced` reports. Running `claude doctor` in the project folder gives you the list of such paths along with the way to block them.